**What does `compliance_configuration_restricted` mean? I got it from the Claude Tag API and figured my key was missing a permission.**

That code is about your organization. `compliance_configuration_restricted` means your organization can't make the change you requested, and using zero data retention is one example of a reason. You'll find the code in `error.details.error_code` in the response.

A missing permission on the key has its own code, `api_key_scope_missing`. That one is resolved by using a key with `read:claude_tag` for `GET` requests or `write:claude_tag` for `POST` and `DELETE` requests. Both codes come from the Claude Tag API, which lets your systems manage Claude in Slack channels and workspaces. It's in beta and available to organizations on a Claude Enterprise plan.